**Claude gets the gist of my images but I want better accuracy on small regions. Is there a technique beyond rewording the prompt?**

Let Claude zoom in. Giving it a crop tool or an agent skill, so that it can look closely at the relevant regions of an image, has proven effective. Testing has shown consistent uplift on image evaluations when Claude can do this. Anthropic presents the technique as a way to boost performance further, on top of the improved vision in Claude Opus 4.5 and Claude Opus 4.6.

You don't have to design the tool from scratch. Anthropic has created a recipe for the crop tool, available at https://platform.claude.com/cookbook/multimodal-crop-tool.